**Fully silencing Claude Tag in a thread**

When asking Claude Tag to reply only on a mention isn't quiet enough for a Slack thread, complete silence there is available through the `!mute` command. Each thread has to be muted separately, and using the command at the top level of a channel does nothing. The silence lasts until someone reverses it: an @-mention that carries a request brings Claude back, and so does this message:

```text
@Claude !unmute
```